List Agent Versions is an endpoint of the beta Managed Agents API on Amazon Bedrock. It uses the GET method, and its path takes the agent's ID in the `agent_id` placeholder:

```
GET /anthropic/v1/agents/{agent_id}/versions
```

The path extends the one used by the Get Agent endpoint, `GET /anthropic/v1/agents/{agent_id}`, with a final `/versions` segment. It belongs to the same group of agent endpoints as Create Agent, List Agents, Update Agent and Archive Agent.